A private equity analyst wants the top row of a slide table to stand out with bold white text on a colored band. The PowerPoint XML Reference in the Pitch Agent's pitch-deck skill, from anthropics/financial-services, shows how a header cell is styled:

```xml
<a:tc>
  <a:txBody>
    <a:bodyPr/>
    <a:lstStyle/>
    <a:p>
      <a:pPr algn="l"/>
      <a:r>
        <a:rPr lang="en-US" sz="1000" b="1">
          <a:solidFill>
            <a:srgbClr val="FFFFFF"/>
          </a:solidFill>
        </a:rPr>
        <a:t>Source</a:t>
      </a:r>
    </a:p>
  </a:txBody>
  <a:tcPr>
    <a:solidFill>
      <a:srgbClr val="E67E22"/>
    </a:solidFill>
  </a:tcPr>
</a:tc>
```

Three settings do the work. The attribute `b="1"` on `<a:rPr>`, the run properties, makes the text bold. An `<a:solidFill>` with `FFFFFF` inside `<a:rPr>` makes it white. A second `<a:solidFill>`, placed inside the cell properties element `<a:tcPr>`, sets the background.

The orange `E67E22` is a placeholder, to be replaced with the template's brand color. The reference says to create the table with python-pptx first and to edit XML only on a backup copy.